React component tree and API architecture are both listed as example topics in the code-map template of Anthropic's Playground plugin, which describes interactive HTML playgrounds for visualizing how a codebase is structured. The React component tree shows components, hooks, context and state. The API architecture map shows routes, middleware, controllers and models.